**My worker host was switched off when I created a session. I assume that session errored out and I have to create it again?**

No, the missing worker doesn't make it fail. In Claude Managed Agents (beta), a self-hosted environment acts as a work queue, and the environment worker is the process on your own infrastructure that serves it. A session targeting that environment sits in the queue until a worker claims it. When no worker is connected, the session remains queued.

To see whether anything is serving the queue, read the stats with the Python SDK and look for a `workers_polling` value of at least 1:

```python
import anthropic

client = anthropic.Anthropic()

stats = client.beta.environments.work.stats(environment_id)
print(f"workers_polling={stats.workers_polling}")
```

`environment_id` is the ID of your self-hosted environment.